**Windows can't resolve the Virtual Machines group name**

*I'm editing our GPO for Claude Desktop, and my admin PC won't accept `NT VIRTUAL MACHINE\Virtual Machines` for "Log on as a service." Does this mean every user's machine needs Hyper-V?*

No, the devices that run Claude Desktop don't need Hyper-V. The requirement applies to the computer where you make the edit. A computer that doesn't have Windows virtualization features enabled can't resolve that group name.

Open the Group Policy Management console on a Windows computer that has Hyper-V enabled, following Microsoft's article "Starting or live migrating Hyper-V VMs fails." In **Add User or Group**, type the name in full instead of searching for it:

```
NT VIRTUAL MACHINE\Virtual Machines
```

Claude Desktop's virtual machine runs under an account in this group, which is why the group needs **Log on as a service**.